**Q: I've heard that retrying a BigQuery job submission is safe as long as I pick the job ID myself. True?**

True for `jobs.insert`, the asynchronous submit call at `POST /projects/{p}/jobs`. It is idempotent if you supply `jobReference.jobId`: retrying with the same ID returns the existing job instead of creating a duplicate. The ID goes in the request body:

```
{"configuration":{...},"jobReference":{"projectId","jobId","location"}}
```

The guarantee does not extend to other calls. The bigquery plugin's REST reference in `anthropics/claude-tag-plugins` says that `jobs.query`, the synchronous query call, and `insertAll`, the streaming insert, are not idempotent. `insertAll` does support a per-row `insertId`, but that gives only best-effort deduplication.